Reasoning about one tool result before calling the next tool is something a developer must ask for when a Claude API request uses a fixed thinking budget. On a model such as Claude Opus 4.5, the deprecated extended thinking type `"enabled"` produces thinking between tool calls only if the request sends the `interleaved-thinking-2025-05-14` beta. For models that return an error for `"enabled"`, nothing needs to be requested, because adaptive thinking already interleaves and the beta has no effect.